**From sweep to merge: the sequence for new fraud detectors**

The fraud-detection skill in the healthcare plugin of Anthropic's anthropics/healthcare repository can suggest additions to its own coverage. PROPOSE-DETECTORS.md lays out the order of events.

**First, the sweep.** The 22 existing detectors, D1-D22, run over the claims. The proposal step comes afterward, and its purpose is to mine the patterns those detectors leave uncovered.

**Next, the referrals file.** Once step 5 of SKILL.md is done, `$FRAUD_OUT_DIR/referrals.final.json` is in place and the proposal step can begin.

**Then the workflow call.** Claude is told to call the Workflow tool with the scriptPath `${CLAUDE_PLUGIN_ROOT}/skills/fraud-detection/workflows/propose-detectors.js` and the args `{ corpusDb, quarter, lob, pluginRoot, dataRoot, outDir: $FRAUD_OUT_DIR }`.

**Scrutiny of candidates.** Two of the gates for a new deterministic detector are lookups in the skill's own files. Non-duplication compares the candidate with the `scripts/dNN-*.js` headers to confirm that D1-D22 don't already cover it. Reference availability asks that the table the candidate cites be present in reference.duckdb, or else that REFERENCE-DATA.md say where to fetch it.

**The write-up.** Claude writes the workflow's return to `$FRAUD_OUT_DIR/proposed-detectors.md` and puts it in front of the user.

**Last, a person decides.** Review and merging are done by a human. The process makes no automatic commits.